**I assumed the examples in a tool definition were only documentation for humans, like sample values on an API reference page. Does Claude ever see them?**

Claude does see them. When a tool definition in the Claude API includes `input_examples`, an optional array of sample input objects, those objects are placed in the prompt next to the tool's schema. There they act as concrete patterns for what a well-formed tool call looks like.

The patterns convey three kinds of information: when an optional parameter should be included, which formats values should take, and how a complex input should be structured. For a weather tool, an example with `{"location": "Tokyo, Japan", "unit": "celsius"}` beside one with only `{"location": "New York, NY"}` shows calls both with and without the optional `unit`.